Nothing else in the company has the name of the new Claude add-on, so a developer at a sports equipment brand is puzzled by a conflict error. The add-on bundles a skill for writing product copy, and the upload named no marketplace.

The clash is between skills, not plugins. In the Plugins API (Claude Enterprise organizations only), `POST /v1/organizations/plugins` without a `marketplace_id` targets the library marketplace. A `409` with the code `skill_name_taken` means the plugin is headed into that library marketplace and one of its skills has the same name as an organization skill.

There are two ways out. The developer can rename the skill inside the plugin and upload again, or the organization skill can be removed in claude.ai. The related code `plugin_name_taken` is a different case, where the plugin's own name is taken in the marketplace.